**The container is running: what is still missing?**

A developer has moved Claude's shell session into a virtual machine and wonders whether the security work is finished. For the Claude API bash tool (`bash_20250124`), it is not. The application should still decide which commands may start, bound what the shell process consumes, keep a history of what ran and what it printed, and strip secrets from the text going back to Claude. Those four needs map to allowlist validation (preferred over a blocklist), resource limits, command and output logging, and redaction.